**`connection_token_workspace_id`**

`connection_token_workspace_id` is the OAuth app setting that holds the app's default workspace in Linked billing, a beta feature of Claude Platform. Requests made with a customer's own access token run in this one workspace of your organization. Every new app needs a default workspace, and the requirement applies even if you never use customers' access tokens.